Consider a self-hosted Claude Managed Agents deployment that began on release 0.15.0 or earlier and has two sandbox values files, both with `egress.mode: gateway`. Its server values file says `earlierNames: false`. For `helm upgrade` to work, both sandbox files must name the server's two Kubernetes Services with the later names: `cma-server` goes in `egress.gateway.serverService`, and `cma-server-egress` goes in `egress.gateway.serverEgressService`.

```yaml
egress:
  gateway:
    serverService: cma-server
    serverEgressService: cma-server-egress
```